Late in the Claude Academy course AI Fluency for Scientists (beta), an epidemiologist named Grace has built her five-task benchmark, a repeatable test of the tasks she cares about. She is ready to try it but is unsure what to type and what a correct response looks like.

The exercise in lesson 38, "Run it twice", uses one short prompt. Grace starts a new chat in Claude, turns memory off for that chat only if it is on, and then sends this as her first message:

```
Run my benchmark.
```

She should get back a table of five items, each marked pass or fail, and Claude should not ask any questions first. That is the result to look for in this run and in the second run, which uses the same prompt in another new chat.